Claude Opus 5.6 and Claude Opus 4.7 have identical platform coverage for task budgets, the beta Messages API setting that gives a model an advisory token total for an agentic loop. Both are supported on the Claude API, Claude Platform on AWS, Claude Models on Google Cloud (Anthropic managed and Google managed) and Microsoft Foundry (hosted on Anthropic). Neither is listed for Microsoft Foundry (hosted on Azure).